`io.modelcontextprotocol/tasks` is the extension identifier with which a Model Context Protocol (MCP) client signals that it supports tasks, the asynchronous handles defined by SEP-2663 (Tasks Extension, created 2026-04-27, status Final). In the proposal's example flow it appears as a key with an empty object under `extensions`, inside `io.modelcontextprotocol/clientCapabilities`, inside `params._meta` of a `tools/call` request:

```json
"_meta": {
  "io.modelcontextprotocol/clientCapabilities": {
    "extensions": {
      "io.modelcontextprotocol/tasks": {}
    }
  }
}
```

The declaration only signals support; the server still decides per request whether to create a task. SEP-2663 does not reflect protocol changes made after finalization.